**Design note: speeding up our multi-step agent on the Claude API**

*Problem.* Our agent answers correctly but slowly. It makes many calls per task, writes long replies, and a handful of tasks run much longer than the others.

*Order of work.* We build the eval before changing anything, as the Claude latency optimization cookbook does. Making an agent fast is the easier part; keeping its desired behavior while doing so is harder. The eval records latency and sets a quality bar, and we hillclimb against it by trying changes and checking each one against the bar.

*Proposed changes.*

1. **Agent loop efficiency.** Compaction moves to the background so that no turn waits for it. Work that is independent goes to subagents. The loop is reworked to need fewer round trips.
2. **Output token management.** We will test two options: a prompt that asks for shorter answers, and structured outputs.
3. **Limiting the longest task.** The slowest tasks get a bound. Such limits can be enforced in our own code or by the Claude API, and we will evaluate both.

*Risks.* Latency varies with service conditions, so a result from one run may not repeat in the next. We will not treat a single run as settled.

*Reference material.* Engineers who want to study the cookbook's notebook should know that a full top-to-bottom run costs about $20 in API credits. The recommended practice is to execute cells live only when experimenting with the inputs.